**Two ways to build with Claude**

Anthropic provides two routes for building on Claude. The Messages API gives direct prompting access to the model, and it suits developers who write their own agent loop or need fine-grained control. Claude Managed Agents is a pre-built, configurable agent harness running in managed infrastructure, and it is aimed at long-running tasks and asynchronous work.

A developer who takes the Messages API route can reach it on seven platforms, and its status is stable on each: the Claude API, Amazon Bedrock, Amazon Bedrock (bedrock-runtime), Claude Platform on AWS, Claude Models on Google Cloud in both its Anthropic managed and Google managed forms, and Microsoft Foundry.

The smallest useful request names a model, sets `max_tokens` and supplies a list of messages. With the Python SDK and Claude Opus 5.6 it reads:

```python
message = anthropic.Anthropic().messages.create(
    model="claude-opus-5-6",
    max_tokens=1024,
    messages=[{"role": "user", "content": "Hello, Claude"}],
)
print(message)
```

This interface is stateless by default, which means that every request carries the full conversation history. A second turn is built by appending the `content` of the response to `messages` under the `assistant` role and then appending a new `user` message. The calling application owns that growing list.